"Make it thorough" is the only quality bar that a market-research consultancy has given its report-writing agent. The developer needs to turn that into points that can be checked on each draft.

For a Claude Managed Agents `user.define_outcome` event, which starts a session on one deliverable, the harness grades each iteration against a rubric. A text rubric can be a Markdown list of checkable criteria, covering the output's location, citations, structure and leftovers. In TypeScript:

```typescript
const STARTER_RUBRIC = `# Report rubric - starter, tune the criteria
- Output is a single \`report.md\` in /mnt/session/outputs/
- Every claim cites a source URL
- Includes a summary table with one row per competitor
- No placeholder text, TODOs, or empty sections remain
`;
```

The string goes into the event as `rubric: { type: "text", content: STARTER_RUBRIC }`, sent with the SDK's `client.beta.sessions.events.send`. The list is a starter, and the consultancy tunes the criteria to its reports.